Nadia, a freelance web developer, found a tool whose readme explains setup only for Claude Desktop and Cursor. It has no `claude mcp add` command, so she nearly gave up on using it in Claude Code.

Model Context Protocol (MCP) servers aren't specific to Claude Code, and instructions written for another MCP client can still be used. Nadia should look for one of three things:

* A URL such as `https://mcp.example.com/mcp` means the server is remote.
* A launch command such as `npx -y <MCP_SERVER_PACKAGE>` means the server runs on her machine.
* An `mcpServers` JSON block is configuration written for another client's settings file.

Each becomes a Claude Code command. An `https://` URL goes with `claude mcp add --transport http`, a launch command goes after `--` in `claude mcp add`, and the object inside `mcpServers` goes to `claude mcp add-json`.